Duplicate messages and tokens kept in plaintext are the two problems to guard against when a cron job, a task run on a schedule, sends alerts to Zoom Team Chat. To avoid duplicates, the job should be idempotent, so that a repeated run has no added effect. Tokens should not be stored in plaintext. Both warnings come from the scheduled alerts example in the team-chat skill of the partner-built Zoom plugin for Claude, in Anthropic's knowledge-work-plugins repository.